**Are there two different clocks on a streaming Claude request in Java? I can't work out which one ends my stream.**

There can be two. The first measures silence: in the Anthropic Java SDK, a stream that has started fails after 5 minutes with no data. You change that idle limit by passing a `Timeout` with a `read` value as the `timeout` of the streaming request:

```java
Timeout.builder().read(Duration.ofMinutes(15)).build()
```

Using `Duration.ZERO` as the `read` value means no limit.

The second measures total duration, and it comes from a `timeout` for the whole request. A value such as `Duration.ofSeconds(30)` ends any stream that lasts longer than 30 seconds, even one that is still delivering data. If your streams stop at a fixed total time, look for a whole-request timeout first.